The nightly job that summarizes reviews for a hotel booking site quit working on Monday. Nothing in the code had changed, but the engineer who originally set it up left the company on Friday, and the offboarding script removed him from the Claude Console organization through the Admin API.

The job was running on his personal key, a Claude API key linked to his own user account. A personal key stops working when its user is removed from the organization, which explains the timing.

To restore the job, the team creates a new key in the Claude Console, since the Admin API cannot create keys. A service account key suits an unattended job: it acts as a service account, a non-human identity, and continues to work even if the user who created it is removed. It does stop if that service account is archived.